Setting a workspace as your app's default in Claude Platform OAuth (beta) determines where Linked billing traffic runs: any request authenticated with a customer's OAuth access token executes in that workspace. Take care before archiving it. Archiving the default workspace revokes every token in it, which affects all customers whose tokens are there and not just one of them.